# How Claude Code reads environment variable values

Claude Code environment variables control behavior such as model selection, authentication, request routing, and feature toggles. Three parsing rules decide what a given value means.

**Numbers.** Timeouts, token budgets, retry counts, and similar numeric variables accept more than plain digits. Scientific notation works, so Claude Code reads `2e3` as 2000. Digit separators work too, so `64_000` becomes 64000. The exception is any variable whose documentation says it takes plain digits only.

**Switches.** A variable that turns a behavior on or off recognizes four words for each state:

| State | Accepted values |
| :- | :- |
| On | `1`, `true`, `yes`, `on` |
| Off | `0`, `false`, `no`, `off` |

Casing is irrelevant, which makes `TRUE`, `Yes`, and `on` equivalent.

**Presence-only variables.** Some variables depart from the switch rule because Claude Code checks only whether they have been set. Any non-empty value activates the behavior, and `0` is a non-empty value. These variables work that way:

* `CLAUDE_CODE_DISABLE_NONESSENTIAL_TRAFFIC`
* `DISABLE_TELEMETRY`
* `DISABLE_ERROR_REPORTING`
* `CLAUDE_CODE_TMUX_TRUECOLOR`

The three shell lines below show the difference on macOS, Linux, or WSL:

```bash
export DISABLE_TELEMETRY=0    # non-empty, so the behavior is on
export DISABLE_TELEMETRY=""   # empty, so the behavior is off
unset DISABLE_TELEMETRY       # unset, so the behavior is off
```

Only the second and third lines turn the behavior off. Claude Code reads shell variables at startup, so a change made this way applies the next time you launch `claude`. Each variable's own documentation also states the rule that it follows.